**How do I switch off the Compliance API for my organization?**

*I turned on Anthropic's Compliance API a while back. Is there a separate procedure for disabling it, or do I have to file a request?*

Use the **Compliance API** toggle that you used to enable it during setup. The same control turns it on and off.

Check two things first. Activity and transcripts that go uncaptured while the API is off can't be recovered afterward. Also, a Claude Console organization with Enterprise Frontier Safeguards can't turn the API off itself. If you find that you can't disable it, ask your Anthropic account team or Anthropic support at support.claude.com.